**Risk register: a code-maintenance assistant on Claude Platform**

The assistant edits repositories, runs shell commands, loads Agent Skills and shows its work live. Each entry names a risk, the platform fact behind it and the planned response.

**R1. A feature combination is rejected late.**
*Basis:* Message Threads in the Claude API use a `thread` field that obeys its own rules, and certain features are unsupported alongside it.
*Response:* Compare the assistant's feature list with the unsupported features during design.

**R2. Thread terms are assumed instead of read.**
*Basis:* Availability and data retention are stated separately for Message Threads.
*Response:* The technical lead reads both before the team commits to threads.

**R3. Shell access is unsafe.**
*Basis:* The Bash tool comes with security considerations, in addition to its schema and reference implementation.
*Response:* Review our handler against all three before launch.

**R4. The file editor is incomplete.**
*Basis:* The Text Editor tool defines a set of commands, and it likewise has a schema and a reference implementation.
*Response:* Write one test per command and use the reference implementation for comparison.

**R5. The live view breaks on malformed input.**
*Basis:* Fine-grained Tool Streaming is how an application receives tool inputs during their writing, and the JSON that arrives may be partial or invalid.
*Response:* Treat parse failures as an expected case with explicit handling.

**R6. A skill does not load as intended.**
*Basis:* Agent Skills follow a folder structure and the `SKILL.md` format, and they load according to defined behavior. The Skills API sits at `/v1/skills`.
*Response:* Check each skill's folder and `SKILL.md` in review, and test loading end to end.

Owners revisit the register whenever the assistant gains a tool or an API feature.